To carry on an analysis that began in a Cowork task, a researcher may need to take that task's files and add them to a new chat. The old task stays available to open, but Claude Science, Claude's beta toolset for scientific research, has relocated from Cowork tasks into chats. That relocation happens when a Team or Enterprise organization switches from the Cowork-only setup to **Chat and Cowork unified**.